`OTEL_METRICS_INCLUDE_REPOSITORY` was added in Claude Code 2.1.269 for OpenTelemetry output. It tags Claude Code's OpenTelemetry metrics and events with repository attributes, whose names follow the pattern `vcs.*`. Commit events can carry a further group of attributes, `vcs.ref.head.*`, and they get these with `OTEL_LOG_TOOL_DETAILS`.